Six people have now joined the email thread on Mei-Ling's cybersecurity deal: a finance director, two engineers, a legal contact, an operations lead and the manager who first invited her in. She cannot tell whose opinion to seek first, and she suspects someone important has not appeared yet.

The Humantic AI plugin for Claude includes a skill called `buying-committee` for deals like hers, where a group makes the decision. It maps that group and helps manage it. Its coverage includes how each member thinks, the points where members will agree and where they will clash, the order in which to approach them, how to equip a champion, and who is missing from the picture. Mei-Ling's two worries, sequence and the absent decision-maker, both fall within that list, as does supporting the manager who brought her in.